**Worked example: reconnecting an MCP server in a Claude Code background session**

Priya has a Claude Code background session running, and she wants to reconnect an MCP server that she named `tracker`. Background sessions run with no interactive terminal of their own, and nothing is attached to this one. She sends `/mcp` to open the settings list and receives:

```text
Can't open MCP settings while no terminal is attached to this background session. This session now shows "needs input" in agent view — open it and run /mcp to manage servers, or use `/mcp enable|disable|reconnect <server>` to steer without the panel.
```

The settings list is an interactive dialog, and it can't open until a terminal is attached. `/install-github-app` and the authentication actions in the MCP server menu respond with a message for the same reason.

Priya can proceed in either of two ways.

**Without attaching.** From the peek panel she sends:

```text
/mcp reconnect tracker
```

The peek panel also accepts `/mcp enable <server>` and `/mcp disable <server>`. These three forms manage a server with no need for the dialog.

**By attaching.** After the refusal, the session is listed under **Needs input** in agent view. She finds it there, attaches, and runs `/mcp` again. With a terminal attached, the command works normally and the list opens.

The **Needs input** listing follows a refused `/mcp` settings list or a refused `/install-github-app`. On Claude Code versions before v2.1.216, the session didn't show up under **Needs input** after those refusals.